**Choosing whether memory content comes back**

A response about a `memory` or `memory_version` may or may not include the `content` text. List, create and update operations default to `basic`, and retrieve operations default to `full`. Asking for `full` on a list operation caps each page at 20 items. The Anthropic Terraform provider exposes this choice between "basic" and "full" as the `view` argument of the `anthropic_beta_memory` data source.

```hcl
view = "full"
```